**Targeting one built-in tool with an override**

Changing the settings of a single built-in Managed Agents tool, such as `bash`, `edit`, `read`, `write`, `glob`, `grep` or `web_fetch`, requires an override object that identifies the tool. The mandatory identifier is `name`, spelled exactly as the tool is; the glob override must say `"glob"`. Repeating that string in `type` is allowed but not needed. Such objects live in the `configs` array of the `agent_toolset_20260401` entry in `tools`, sent to `POST /v1/agents` in the Claude API with the beta value `managed-agents-2026-04-01` in `anthropic-beta`.

```json
{"name": "glob", "enabled": true}
```